**My understanding is that agencies holding criminal justice records or federal tax data generally skip Claude Enterprise. Have I got that right?**

Yes, that matches what Anthropic describes. Claude Enterprise is not FedRAMP authorized. Agencies with criminal justice information (CJIS), federal tax information (covered by IRS Publication 1075), or similarly restricted data therefore typically pick another deployment. The usual choices are Claude for Government, Claude through Amazon Bedrock in AWS GovCloud, or Claude through Google Cloud Vertex AI with Assured Workloads, all of which are FedRAMP High. One condition goes with this: the agency uses Claude inside an environment that its own security team has approved. Anthropic presents this as the typical practice of such agencies.